The cold-start interview for the commercial-legal plugin, in Anthropic's claude-for-legal repository, ends its questions for teams with no playbook on three topics. Term and termination covers the notice needed for termination for convenience, the longest acceptable notice-to-cancel on auto-renewal, and whether termination fees are ever acceptable. Governing law is sorted into preferred, acceptable and never. The last topic, "The one thing", asks which single problem would make the user refuse to sign a contract.